**Why repository files can remain after a user loses access**

Losing access to a repository doesn't always clear its files from a project. Every copy remains during an expired or revoked GitHub sign-in, while GitHub is unreachable, and while the GitHub IP allow list rejects the device. Copies somebody edited survive too, short of deleting the project, which deletes the copies. Otherwise lost access, disconnecting GitHub, or an admin block on `get_file_contents` triggers removal once the user next opens the project's page or Claude works there. These rules govern files added through the local GitHub connector in Claude Desktop 20.12914.0 or later on third-party inference.